The Claude Messages API is stateless by default, so each request carries the full conversation history in `messages`. Continuing a conversation takes two additions to that list. First, the previous response's `content` goes in as a message with the `assistant` role. After it comes the next message with the `user` role, and the whole list is sent again.